Complaints from unhappy customers land in Tomás's support queue every week, and he suspects that they could steer what the developers fix next. He asks whether any team has tied user frustration to its testing of AI output.

A session at Code w/ Claude Tokyo reported doing so. Its page is claude.com/code-with-claude/session/tyo-ext-evals-for-taste, and its subject was an eval system, a setup for testing model output. The session description calls the system rubric-driven (judged against set criteria) and replayable (able to be run again), and says it was built from real user projects.

The part that concerns Tomás is what happened next. In the description's words, the system "Evolved into dev flywheel powered by real user dissatisfaction signals." A development flywheel is a self-reinforcing cycle of development work, and by the description's account, signs that real users were unhappy were what drove this one.